**How do I choose the region for a new workspace on Claude Platform on AWS? And can I reach it from another region's endpoint later?**

When you create a workspace, it is bound to the AWS region of the endpoint you call to create it. Call the `us-west-2` endpoint and you get a `us-west-2` workspace.

As for reaching it from elsewhere, you can't. Every workspace belongs to a single AWS region, so one created in `us-west-2` is accessible only through the `us-west-2` endpoint.

That binding doesn't pin where model inference runs. To pin inference to a geography, configure a workspace default or set the `inference_geo` parameter on each request. The parameter is supported on Claude 4.6 and later models, and earlier models return a 400 error.